**Q: Which join error codes does the Zoom plugin's Component View skill check for?**

It checks three. In the skill's example for Zoom Meeting SDK Web Component View, the catch block around `await client.join()` switches on `error.reason`, the field that carries the error code. `WRONG_MEETING_PASSWORD` is reported as an incorrect password, `MEETING_NOT_START` as a meeting that has not started, and `INVALID_PARAMETERS` as invalid join parameters. Any other code reaches the default case, which logs the description held in `error.message`.

```javascript
switch (error.reason) {
  case 'WRONG_MEETING_PASSWORD':
    console.error('Incorrect password');
    break;
  case 'MEETING_NOT_START':
    console.error('Meeting has not started');
    break;
  case 'INVALID_PARAMETERS':
    console.error('Invalid join parameters');
    break;
  default:
    console.error('Join failed:', error.message);
}
```